**I'm new to Claude Code. Was there a command for reading what changed between versions without leaving my session?**

Claude Code added one in version 0.2.37 on April 2, 2025: the `/release-notes` command. It let users view the release notes at any time. It is a slash command, meaning a command that you type in the Claude Code prompt starting with `/`:

```
/release-notes
```

Release notes for Claude Code cover new features, improvements and bug fixes by version. To match them against your own installation, run `claude --version` in your terminal, which reports the installed version. The same 0.2.37 release also let `claude config add` and `claude config remove` accept multiple values.